**I assumed each Docker Compose host in a Claude Enterprise MCP tunnel gets its own CA. True for the second host we added?**

It doesn't get one. The first host is the one you set up first, and an added host uses that first host's server certificate and certificate authority (CA).

This affects the CA fingerprint record that you make before removing any install of the tunnel. For the added host's entry, write down each fingerprint of the first host whose certificate it uses. If the first host has more than one fingerprint, all of them go against the added host too. Later, when CAs are revoked, any fingerprint recorded for an added host that stays must be left in place.